"Leave room for the next option" is a rule in the `CLAUDE.md` of anthropic-sdk-rust, Anthropic's Rust SDK for the Claude API. It limits a positional argument to something the call can't do without. A timeout, a limit or a switch is a setter instead, either on a builder or on the future. Tuples are not used for values that may gain a part. A `bool` is allowed only as the one argument of a setter named after it.